**Upgrade planner: will the next model version still compact on my platform?**

Changing a model version can move an application off its platform's list for keep-tail compaction, the Messages API beta (`compact-2026-09-04`) that replaces older turns with a summary while recent turns are resent verbatim. Four upgrade paths illustrate the check.

**Claude Sonnet 5.5 to Sonnet 5.6.** Sonnet 5.5, like Sonnet 5, is listed wherever the feature is offered. Sonnet 5.6 is listed on all of those platforms but plain Amazon Bedrock. A plain Bedrock deployment should stay on 5.5 to keep the feature.

**Claude Sonnet 4.6 to Sonnet 5.** This step widens coverage. Sonnet 4.6 is unlisted on plain Amazon Bedrock and on Microsoft Foundry (hosted on Azure), and Sonnet 5 is listed on both.

**Claude Fable 5 or 5.1 to Fable 5.2.** The two earlier versions have a single gap, Azure-hosted Foundry. Fable 5.2 keeps that gap and adds plain Amazon Bedrock.

**Any Haiku model to Claude Haiku 5.5.** No other Haiku version is listed for the feature. Haiku 5.5 is on every list: the Claude API, Amazon Bedrock, Amazon Bedrock (bedrock-runtime), Claude Platform on AWS, Claude Models on Google Cloud (Google managed), and Microsoft Foundry under either hosting.

**Extra step for Foundry users.** Confirm the hosting first, because it decides the list. With Anthropic hosting, Foundry matches Google Cloud (Google managed) at 17 models, which covers every target above. With Azure hosting, the choices are Opus 5.5, Opus 5, Opus 4.8, Sonnet 5.6, Sonnet 5.5, Sonnet 5 and Haiku 5.5. The Sonnet and Haiku targets above are on that list, and the Fable target is not.